The live progress pane of the code-modernization plugin for Claude Code does not read any programming language itself. After `/code-modernization:modernize-map` has run, its map comes from `topology.json`. Before that, the map is read off the legacy tree in one of three ways. Where there are build files (Maven, Gradle, npm, .NET projects, Go, Cargo, Python packages, Composer and more), each build module gets a tile. A tree without build files gets one tile per source file, and a tree too big for that gets one tile per directory.